Getting an answer from Claude inside a Slack thread takes two steps. First, someone adds Claude to the channel; it does not have to be an admin, since any user or teammate can do it as well. Second, a person tags Claude in that channel, and Claude answers in that thread. This tag-and-reply pattern is the basic way of working with Claude Tag, Claude's presence as a Slack workspace member.